A honeymoon planning site wants one chat that searches both airfare and hotels, with well-formed arguments for each backend. On the Claude API, strict tool use provides this: `strict` is set on each tool definition, and every schema is `"type": "object"` with its own `properties`, `required` list and `"additionalProperties": False`. In the Python SDK:

```python
client = Anthropic()
response = client.messages.create(
    model="claude-opus-5-6",
    max_tokens=1024,
    messages=[{"role": "user", "content": "Plan a trip from New York to Paris for 2 people, departing June 1, 2026"}],
    tools=[
        {
            "name": "search_flights",
            "strict": True,
            "input_schema": {
                "type": "object",
                "properties": {
                    "origin": {"type": "string"},
                    "destination": {"type": "string"},
                    "departure_date": {"type": "string", "format": "date"},
                    "travelers": {"type": "integer", "enum": [1, 2, 3, 4, 5, 6]},
                },
                "required": ["origin", "destination", "departure_date"],
                "additionalProperties": False,
            },
        },
        {
            "name": "search_hotels",
            "strict": True,
            "input_schema": {
                "type": "object",
                "properties": {
                    "city": {"type": "string"},
                    "check_in": {"type": "string", "format": "date"},
                    "guests": {"type": "integer", "enum": [1, 2, 3, 4]},
                },
                "required": ["city", "check_in"],
                "additionalProperties": False,
            },
        },
    ],
)
```

When the stop reason is `tool_use`, each call's `input` follows its tool's schema and `name` is valid. If the response stops with `schema_enforcement_failed`, the site discards it and runs no calls.